The same Opus version on three clouds

A consultancy serves clients on AWS, Google Cloud, and Microsoft, and its platform engineer, Luis, wants every consultant's Claude Code to use Opus 4.8 whichever account they are in. He needs to know how the ID is written for each provider.

He pins the `opus` alias by setting `ANTHROPIC_DEFAULT_OPUS_MODEL` to a version-specific ID in the provider's own form.

On Amazon Bedrock:

```bash
export ANTHROPIC_DEFAULT_OPUS_MODEL='us.anthropic.claude-opus-4-8'
```

On Google Cloud's Agent Platform and on Microsoft Foundry:

```bash
export ANTHROPIC_DEFAULT_OPUS_MODEL='claude-opus-4-8'
```

Only the Bedrock example carries the `us.anthropic.` prefix. To pin the other model families, Luis applies the same pattern to `ANTHROPIC_DEFAULT_FABLE_MODEL`, `ANTHROPIC_DEFAULT_SONNET_MODEL`, and `ANTHROPIC_DEFAULT_HAIKU_MODEL`, giving each a version-specific ID for that provider. Pinning lets him control when consultants move to a new model.